Self-hosted sandboxes place two responsibilities on the operator of Claude Managed Agents (beta). The first concerns data: copies of tool inputs and outputs on your own infrastructure are yours to retain or delete. The second concerns monitoring: an `agent.tool_use` event can be waiting for your sandbox to return the tool's result, so your sandbox is a place to look when such an event is pending.